A breaking change was accepted for how Model Context Protocol (MCP) servers send their own requests to clients, such as an elicitation request during a tool call. The approach used before was replaced, not kept as the way to send these server-initiated requests. The mechanism that takes its place is Multi Round-Trip Requests, described in the proposal SEP-2322 from 2026-02-03. Anything the protocol changed after that proposal was finalized is documented in the current MCP specification.